The `data` array can come back with no elements when you request Security posture activities from Anthropic's Compliance API Activity Feed, and that response is valid. Only changes made since the feed began recording these activities for the organization are held there, so it has nothing to return until an attestation (a person's recorded statement about a security control) is made or changed. To investigate, confirm that the organization has these activities, ask someone to attest to a control, wait a while, and send the request again.